**I'd love to give Claude Code a long task, close my laptop, and look at the result on my phone during my commute. Will it die when I disconnect?**

That depends on the kind of session. A Claude Code cloud session runs on a cloud VM, continues after you disconnect, and persists across devices, so work you begin on the laptop will be waiting for review on your phone. A local session runs on your own machine and does not keep going once you disconnect. The third option is a local session with Remote Control, which lets you chat from claude.ai or the mobile app, but it runs only as long as the session remains open on your machine. For your commute, choose a cloud session.